**So ASAPP picked Claude purely for data security, and model behavior had nothing to do with it?**

That leaves out a factor. Security led ASAPP, a customer service AI company, to Claude in Amazon Bedrock, but Anthropic's case study also calls Claude's alignment capabilities a crucial differentiator. Gabe Maggiotti, Director of Machine Learning Engineering at ASAPP, said, "We have experienced that Anthropic has better alignment." The case study explains the term through a contrast: where other AI models might ignore instructions or make problematic assumptions, Claude adhered to defined parameters. This reflects ASAPP's reported experience, and the case study does not identify the Claude model version or the other models being compared.